Editing one line in a container image should have moved a brewery's tasting-note writer to another AWS region, yet the Go service keeps calling the old one. The developer changed `AWS_DEFAULT_REGION`, while the base image still exports `AWS_REGION`.

For the beta Claude Platform on AWS client, `AWS_DEFAULT_REGION` is only a fallback. The lookup order is:

1. The region option passed when creating the client (`AWSRegion` in Go, `aws_region` in Python).
2. The `AWS_REGION` environment variable.
3. The `AWS_DEFAULT_REGION` environment variable.

Every SDK except Java follows this order, so the edited value was never reached. The developer should change `AWS_REGION` itself, remove it so that the fallback applies, or set `AWSRegion` on the client created with `anthropicaws.NewClient()`. The chosen region should be the workspace's region, since each workspace is bound to a single AWS region.